**Q: What will members see after we restrict models in Claude Enterprise? And why would an enabled model be missing from one app?**

In every product covered by Claude Enterprise model access settings, the model picker lists only the models that the member has access to. The effort menu likewise leaves out levels above the organization's cap or a role's cap. One exception is Claude Code CLI versions earlier than 2.1.199, which still show disabled options but have requests using them rejected. As for the missing model, availability also depends on the product. Each product supports a different set of models, so enabling a model makes it appear only in the products that support it.